"Remove from team" is the option that revokes a pending member invitation on Claude Team and Enterprise plans. It is reached through Organization settings > Members: click the "Pending" tab, find the invited member, and select "Remove from team." The label matches the one used to remove an existing member from the organization, but when it is chosen for someone under the "Pending" tab, it withdraws the outstanding invite.